**So I got a promotional email that says it's from Anthropic, and the same week a stranger offered to sell me Anthropic shares. Does Anthropic publish anything I can check these against?**

Two articles in the Claude Help Center apply, and both belong to the "Privacy and legal" collection at support.claude.com. For the email, see "Official Anthropic marketing email addresses", the article devoted to the official addresses for Anthropic's marketing mail. For the share offer, read "Unauthorized Anthropic stock sales and investment scams", which deals with unauthorized sales of Anthropic stock and with investment scams.